**Sentry's Agent Plugin for Claude Code in the triage quickstart**

Sentry's Agent Plugin for Claude Code gives the guided setup of the Sentry triage quickstart (`managed-agents/sentry` in anthropics/claude-quickstarts) an authenticated Sentry MCP connection. With that connection, Claude can list the user's organizations and projects and confirm the triage target with the user instead of guessing. The plugin's server is named `sentry`. If Claude reports that server as unauthenticated, the user runs `/mcp` inside Claude Code and signs in.